"AI capabilities and limitations", a Claude Academy course, teaches that two things shape what a large language model knows: its knowledge cutoff and the uneven coverage of its training data. Uneven coverage means that rare, niche or contested subjects are weaker than mainstream ones. By the end of the course, learners should be able to describe these effects and to recognize when web search, retrieval or tool use is the fix.